**Display defaults for thinking belong to the model**

The display default is the `display` value that the Claude API applies to thinking when a request doesn't set one, and each Claude model has its own. Many models default to `"omitted"`, which returns thinking blocks with a signature and no text. To read a summary, set this inside `thinking`:

```json
"display": "summarized"
```

Even then, Claude Opus 5.6 and Claude Sonnet 5.6 can return an empty block. An empty block with a signature is valid and is sent back like any other.